The tool `search_jobs` belongs to the Dice listing in the Claude Marketplace, and it is the only tool that the listing names. Dice connects Claude to a database of active tech jobs, and its Marketplace page, at claude.com/marketplace/plugins/dice, shows this single entry under the heading Tools.